**The `<claude-code-hint />` tag in Claude Code**

`<claude-code-hint />` is a one-line tag that a CLI or SDK writes to stderr when it detects that it is running inside Claude Code. The tag lets the tool's maintainer prompt Claude Code users to install the maintainer's plugin. It works only for a plugin listed in `claude-plugins-official` or in another marketplace that carries one of Anthropic's official marketplace names. The community marketplace, `claude-community`, does not count as one of those marketplaces.